**My understanding is that through the Titan Email plugin Claude can read more than just messages, like my calendar availability and contacts too. Correct?**

That's correct. Titan MCP, the integration behind the Titan Email plugin in the Claude marketplace, gives Claude read access to four things in a Titan business email account. The first is email, which Claude can search, open as individual messages or whole threads, and browse by folder and label. The other three are calendar availability, tasks and contacts. Whether the integration is available depends on the user's Titan plan, which varies by provider.